The operations director of a solar installation group asks for one slide: where each business unit's Claude security settings stand today, and how they moved this year. The developer hopes that a single request returns everything.

It takes two parts of the Compliance API. The Security posture results endpoint answers what a control's result is at the time of the request, a control being one recommended setting or practice. It is meant for reporting across the organizations under a parent organization, but each call reads one organization, so the script calls it once per unit's Claude Enterprise organization, using the `read:compliance_org_data` or `read:org_audit` scope.

The endpoint returns no history. For the year's movement, read the Activity Feed, which records when someone attests to a control, changes an attestation, or clears one, and sometimes when one ends automatically.